**Worked example: did the rewrite make CLAUDE.md shorter?**

A developer has condensed `CLAUDE.md`, a file tracked in git, and has not committed yet. She wants to know whether the new wording uses fewer tokens (the units a model's tokenizer splits text into) on `claude-opus-5-6`.

Her first step with the Anthropic Python SDK is to size the file as it stands. The file's contents become the user message, and the answer comes back in `input_tokens`:

```python
from anthropic import Anthropic

client = Anthropic()
resp = client.messages.count_tokens(
    model="claude-opus-5-6",
    messages=[{"role": "user", "content": open("CLAUDE.md").read()}],
)
print(resp.input_tokens)
```

That number describes only the new text. The Claude API's `count_tokens` endpoint is stateless, so it holds no earlier count to compare against. Finding the change takes two separate counts and a subtraction in her own code.

She wraps the call in a helper, fetches the committed text with `git show`, and reads the working copy from disk:

```python
from anthropic import Anthropic
import subprocess

client = Anthropic()
def count(text: str) -> int:
    return client.messages.count_tokens(
        model="claude-opus-5-6",
        messages=[{"role": "user", "content": text}],
    ).input_tokens

before = subprocess.check_output(["git", "show", "HEAD:CLAUDE.md"], text=True)
after = open("CLAUDE.md").read()
print(count(after) - count(before))
```

Because the expression is `count(after) - count(before)`, a negative result means that the rewrite uses fewer tokens than the last commit, and a positive result means that the file grew. Both counts name the same model, which is the one she uses for inference.